`cited_text` in a Claude API PDF citation holds the document's own wording, whereas the text block that carries the citation holds Claude's wording. The Claude Cookbook's Citations notebook, which uses `claude-sonnet-5-5` with the Python SDK, shows the difference on Amazon's 2023 shareholder letter. The answer presented segment revenue as a bullet list, and the citation quoted the letter's original sentence.

```json
"cited_text": "By segment, North\r\nAmerica revenue increased 12% YoY from $316B to $353B, International revenue grew 11% YoY from\r\n$118B to $131B, and AWS revenue increased 13% YoY from $80B to $91B.\r\n"
```